**Q: The auto mode update steps keep saying "restart the runner." Our Claude Code runners are spawned on demand. How does that translate?**

For on-demand Claude Code self-hosted runners, which the orchestrator boots through your `spawn-runner` hook, make the changes in the image and environment variables that the hook uses. Don't restart these runners. Wherever a step says to restart, start a new session on a newly started runner instead.

The update is needed because auto mode's checks are moving from Claude Code to the server, and runners should be updated before February 16, 2027, to the latest version (v2.1.345 at minimum). Try it on one runner in its own test environment first. Self-hosted environments are in public beta on Team and Enterprise plans.